**Q: I'm about to open a PR on the Anthropic Python SDK and would love to dodge the usual design comments. Anything about parameters, copies or subclassing I should check?**

CLAUDE.md, the contributor guide in `anthropics/anthropic-sdk-python`, names a mistake for each.

A parameter that does nothing on one path should not be exposed on that path, because callers will assume it works.

Before making a defensive copy, check whether it is needed. Keep it only when you can name the mutation it prevents, and pin that with a test.

Don't pass the subclass into `super().__init__()`. To learn which members a subclass overrode, mark the base implementations with a small decorator or a private attribute, then filter on that mark.